**Q: I'm new to all this. Could you walk me through what happens, in order, when a Zoom recording gets copied to my storage? I think removing it from Zoom afterward is up to me.**

You're right that deletion is optional. The Recording Download Pipeline in the Zoom plugin (anthropics/knowledge-work-plugins) lays out five steps:

1. The meeting ends and the cloud recording completes.
2. Your endpoint receives the `recording.completed` webhook, the event Zoom sends about the finished recording.
3. You download the recording via the Zoom API.
4. You upload it to your own storage.
5. Optionally, you delete it from the Zoom cloud.

In the plugin's example handler, that last step appears as a commented-out call, `// await deleteZoomRecording(uuid);`, intended to run only after a successful upload.